`xhigh` is the effort level between `high` and `max` on Claude Fable 5.2, with effort being the control for how much the model thinks and how many tokens it uses. Reserve it for your hardest long-running coding and agentic work, and only where you have measured a gain. On Anthropic's internal coding evaluations, `xhigh` raised scores slightly while using many more tokens.